At an engineering firm, a simulation-report agent runs on in-house machines. One job was picked up with the wrong inputs, and the usual fix has been to log in to the machine and kill the process by hand. The developer wants a "Stop" button in the operations console.

For self-hosted environments in Claude Managed Agents (beta), meaning those with `config` set to `{"type": "self_hosted"}`, the StopWork operation stops a claimed work item, an entry already taken from the environment's work queue. The path names both the environment and the item:

```
POST /v1/environments/{environment_id}/work/{work_id}/stop
x-api-key: <key>
anthropic-version: 2026-10-21
anthropic-beta: managed-agents-2026-04-01
```

Authentication for this endpoint is by `x-api-key`, so the console's request carries the API key in that header. The corresponding method in the Python and TypeScript SDKs is `client.beta.environments.work.stop`.